**Our project is finished for now. I figured I'd archive its Workspace in the Claude Console and restore it if we pick the work up again. Any downside?**

There is no restoring it, because archiving a Workspace cannot be undone. It also archives every API key in that Workspace. Archiving is meant for a Workspace that you no longer need but whose historical data you want to keep, so hold off if the project may resume. When you are certain, open the Workspaces page in the Claude Console, click the ellipsis beside the Workspace, and confirm that you want to archive it. The default Workspace cannot be archived.